Claude Models on Google Cloud (Anthropic managed) supports calling the Rate Limits API endpoints that read limits. Requests on that platform differ from direct Claude Admin API requests in two ways: they go to the platform's base URL instead of `https://api.anthropic.com`, and they authenticate with the platform's credentials instead of an Admin API key.